A language-tutoring app opens each lesson with long teaching instructions and several tool definitions, and marks them for caching. Later turns no longer include those instructions, so the developer wonders whether the marks still do anything, and whether he can shift one further down the chat.

The app runs on message threads, a beta of the Claude Messages API (header `message-threads-2026-08-12`). A create request starts the thread with the full conversation, and continue requests add only new messages. Any `cache_control` breakpoint from the create request keeps working on all later turns when it sits on `tools`, on `system`, or on a message block that precedes the last one. His instructions and tools are therefore covered.

Shifting a mark is not possible. A continue request can't send an earlier message again, so a breakpoint can be neither moved nor removed once sent. He should settle those positions before sending the create request.